**Checking that my `ui.render` hook keeps what `next(e)` returned**

*My Claude Code mod wraps a render site, and I want a test proving my hook doesn't drop the content that comes back from `next(e)`. Is there a built-in check?*

There is, on Claude Code v2.1.321 or later. The handle from `$.ui.mount` has `keepsBeneath()`. In a test that registers no `ui.render` stub, it resolves to `true` if the drawing includes what `next(e)` returned, and to `false` if your hook left that out.

```typescript
// ui is the handle returned by $.ui.mount
expect(await ui.keepsBeneath()).toBe(true)
```

A stub is a handler your test registers with `on` to answer in Claude Code's place. Once a test registers one for `ui.render`, switch approach: use the handle's `find` method to look for the elements that stub drew.